Watching the event stream of a Claude Managed Agents (beta) session, you will see your own outcome event reappear. An outcome is a rubric-graded goal sent as `user.define_outcome`, and the server echoes that event back. The returned copy has two values that your client did not choose, because the server assigns them. Read them from the echo rather than generating them yourself. Their names are `outcome_id` and `processed_at`.